For 44,000 employees spread across 150 countries, user questions are turned into insights and visualizations by 15+ specialized AI agents working together. The agents are orchestrated within a multi-agent system that has Claude at its core. L'Oréal is the company that built it, and Anthropic presents the system as an example in its article "How leading retailers are turning AI pilots into enterprise-wide transformation".